Before adding sourced answers to a gardening advice app, a developer starts writing a sentence splitter for his three kinds of material: plain text articles, PDF seed catalogs and planting checklists stored as separate items.

He can drop the splitter. With the citations feature of the Claude API, the splitting, called chunking, depends on the document type:

- **Plain text documents:** the API chunks the content into sentences.
- **PDFs:** the API extracts the text and chunks it into sentences.
- **Custom content documents:** the API uses the supplied content blocks as they are, with no further chunking.

The articles and catalogs can be sent whole. The checklists are already divided the way he wants, so each item can become one content block in a custom content document. Every document in the request needs `citations.enabled=true`.